Reported numbers on Claude Code should reflect what is happening across every developer's session, and an on-demand technical webinar on claude.com ties that goal to where accuracy is maintained. Its approach is to keep two kinds of data, cost data and access data, accurate at the infrastructure level. The topic is taught in the webinar "How to control costs and show ROI for Claude Code on Google Cloud".